**Q: I've never used Fingerprint before. Can I sign up without paying and then use it with Claude?**

Signing up is free. The Claude marketplace listing for the Fingerprint connector tells people who are new to Fingerprint to sign up for free at fingerprint.com. A Fingerprint account is the starting requirement: to get started with the connector, you connect it to that account. Fingerprint is a device intelligence platform for fraud prevention, and the connector, called the Fingerprint MCP Server, lets Claude query identification events and manage your Fingerprint workspace. People who already have an account can go straight to connecting it.